# Worked example: one lockfile, from setup to smoke test

A developer wants to try the Cloudflare Containers demo from anthropics/claude-quickstarts, which runs each managed-agent session in its own container, and may try another provider afterwards.

She confirms the prerequisites first: Node 20+, `jq`, version 2.0 or later of the `ant` CLI, and a Cloudflare account with Containers enabled. For authentication she runs `ant auth login` once; exporting `ANTHROPIC_API_KEY` would also work.

In `managed-agents/self-hosted-sandboxes/webhook-demo/` she runs `ant apply .`. The command reads the agent from `agents/webhook-demo.md` and the self-hosted environment from `environments/webhook-demo.yaml` and displays its plan. After she approves, it creates both and writes their IDs to `claude-lock.json`. In the Console she opens Environments, selects the new environment, and mints a key under Keys.

With the Worker deployed and its webhook registered, she tests from the `cloudflare-containers` directory. The lockfile is keyed by the file that declares each resource:

```sh
lock=../webhook-demo/claude-lock.json
agent=$(jq -r '.resources["./agents/webhook-demo.md"].id' "$lock")
environment=$(jq -r '.resources["./environments/webhook-demo.yaml"].id' "$lock")
```

She passes those values to `ant beta:sessions create` through `--agent` and `--environment-id`, supplies a `user.message` with `--initial-event`, and watches the logs with `npx wrangler tail`.

Later she needs sessions that cannot claim each other's work. `cloudflare-containers/` does not fit, because it exposes the environment key to the agent. Her alternatives are `cloudflare-worker/`, which keeps the key away from anything the agent can read, or `modal/`, `daytona/`, `vercel/` and `docker-memory/`, which issue each sandbox a per-session token. If she picks another of the five webhook-started providers, she does not repeat `ant apply .`, since they all share the `webhook-demo/` directory.